To spot emerging fraud patterns, a design from Anthropic has Claude go through historical data stored in Amazon S3 by means of Bedrock's batch inference and then pass its findings to real-time monitoring agents. Customer communications, social media signals and dark web intelligence are added as unstructured inputs. Anthropic's financial services guide to building autonomous AI agents calls this pattern recognition and anomaly detection and says it reaches beyond traditional rule-based systems.